# The limit on registered gateways in Claude Tag federated agent access

Federated agent access gives Claude a short-lived identity token in place of a stored long-lived credential for your systems. An organization can accept that token in more than one way. With an authorization server, an OAuth 2.0 server that the organization runs receives the identity token at its token endpoint and decides whether to issue an access token for it. The alternative is a gateway, where the organization's own service checks the identity token each time a request arrives.

Although these are separate connection types, they share a ceiling. Each organization may have no more than 5 registered gateways, and the token endpoints of authorization servers are included in that count. An organization with few actual gateways can therefore still reach the limit through its authorization servers.

When an admin tries to connect an authorization server and no place is free, the console shows this message: "This organization has reached its limit of 5 registered gateways, which includes token endpoints". The remedy is to open the **Gateways** table on the **Federated agent access** page, remove a row that is no longer in use, and then connect the server.

Unused rows can be left behind by earlier removals. Clicking **Remove** in the **Authorization servers** table, then **Remove server**, ends the connection, and Claude stops using it within about a minute. The server's audience address, however, stays registered as a gateway. Its place in the limit is released only when that address's row is also removed from the **Gateways** table.

Connecting a server requires an organization Owner or an admin with full Claude Tag management permission. The page is under **Claude Tag** in the admin settings sidebar.